**Q: The agent sent me text, so it's finished, right? I close the stream on the first `agent.message`. Also, where would a refusal show up? (Claude Managed Agents with async tools, Python.)**

An `agent.message` doesn't finish the turn, and a `session.error` doesn't either. Anthropic's example client prints both and keeps reading. After an error, the scripts that the agent writes to call its tools can stay open.

```python
if event.type == "agent.message":
    for block in event.content:
        if block.type == "text":
            print(block.text)
elif event.type == "session.error":
    print(f"Session error: {event.error.message}")
elif event.type == "session.status_idle":
    if event.stop_details:
        print(f"Stopped early: {event.stop_details.type}")
```

An early stop such as a refusal is reported in `stop_details.type` on the idle event. The turn ends at an idle whose `stop_reason.type` isn't `requires_action`, or at `session.status_terminated`.